**Decision Guide: Will a Managed Agents Webhook Work Here?**

Webhooks let Claude Managed Agents notify an HTTPS endpoint of resource changes, as an alternative to polling or holding a server-sent events (SSE) stream open. These questions settle whether a planned integration fits.

**Is the goal to track edits to individual memories?** Poll the memory-versions endpoints. Memories and memory versions never generate webhooks, and `memory_store.updated` was intentionally left out of the event types.

**Is the goal to react to an environment's self-hosted work items?** A webhook cannot serve this, because those work items emit none.

**Is existing SSE code being moved to webhooks?** Webhooks can replace the held stream, but the event names need rewriting, as the two channels use separate namespaces:

| Channel | Idle event | Outcome grading event |
|---|---|---|
| SSE | `session.status_idle` | `span.outcome_evaluation_end` |
| Webhook `data.type` | `session.status_idled` | `session.outcome_evaluation_ended` |

**Does the planned URL redirect elsewhere?** Register the final destination. Redirects are never followed, and one `3xx` reply disables the endpoint on the first attempt, recording `auto-disabled: endpoint URL returned a redirect (3xx)` in `disabled_reason`.

**Does the hostname point to a private address?** That receiver is unsuitable. If the URL resolves to a non-public IP at connect time, the endpoint is switched off at once with `auto-disabled: endpoint URL resolved to an invalid address`. The URL must use HTTPS on port 443 with a publicly resolvable hostname.